A QA tester approves dozens of test cases a day in a review panel and is tired of tabbing to the approve button each time. The panel comes from a Claude Code mod she maintains, a plugin whose JavaScript draws its own interface.

The `hotkey` prop on a `Button` lets her press it with one key. The value is one digit or one lowercase letter:

```javascript
Button({
  key: 'approve',
  label: 'Approve (a)',
  hotkey: 'a',
  onPress: async () => {
    approved += 1
    $.ui.invalidate('ui.render')
  },
})
```

While the pane has keyboard focus, `a` presses the button, unless an `Input` has the focus, in which case the letter goes to the field. The label names the key because the terminal shows no hotkey on a default bracketed button. Teammates in the VS Code extension won't benefit, since hotkeys do nothing there. They click the button or press Enter on it.